**Every morning on our virtual desktops, Claude asks people what kind of work they do and then starts a setup task again. Is something broken?**

It points to a desktop that resets without keeping the user's app data. In Claude Desktop 20.3155.0 or later on third-party (3P), the app can ask that question again after each such reset, and Claude can then start the guided setup again as a new task.

The app doesn't ask in two cases:

* Windows signed the user in with a temporary profile.
* Windows created the user's profile folder less than a day ago, and the desktop is a remote session, runs multi-session Windows, or has a profile tool such as Citrix Profile Management.

To preserve the data, keep each user's whole Windows profile, including `%LOCALAPPDATA%`, between sign-ins.